**Updating `data/tls.crt` and `data/tls.key` on added MCP tunnel hosts**

`data/tls.crt` and `data/tls.key` must be refreshed on each added Docker Compose host of a Claude Enterprise MCP tunnel after every renewal or new certificate authority (CA). Work on one added host at a time. Copy both files from the first host (the one set up first), give them owner `65532` and mode `0600`, and delete any transfer copy. Then create both containers again, because a running proxy doesn't see a file that `mv` or `install` replaced.